**Q: I inherited a firewall config with five `34.162.x.x` entries labeled "Anthropic." Are they still needed?**

If they match the list below, delete them. These are phased-out outbound addresses that Anthropic has stopped using:

```text
34.162.46.92/32
34.162.102.82/32
34.162.136.91/32
34.162.142.92/32
34.162.183.95/32
```

Remove them from every firewall rule or IP allowlist where they appear. Anthropic's fixed outbound IPv4 ranges, which it uses to connect to systems such as your MCP server, are `160.79.104.0/21` and `153.61.208.0/20`. Those are the entries to allow if your firewall restricts connections from Anthropic services.